**Q: I'm new to OpenShell. I believe `/v1/denials` reads from the plain log rather than the JSON one. Is that so, and where do the files live?**

That's right. NVIDIA OpenShell's policy advisor guide (v0.1.2) lists two read-only local logs that help when debugging policy behavior. The first, `/var/log/openshell.YYYY-MM-DD.log`, is the shorthand log of sandbox activity, and it is what the `/v1/denials` endpoint of the local policy API reads from. The second, `/var/log/openshell-ocsf.YYYY-MM-DD.log`, holds full OCSF JSON events and is useful for SIEM ingestion. That OCSF file is written only when the `ocsf_json_enabled` setting is on, and `/v1/denials` does not use it.